**The `anthropic-skills:<name>` label in Claude Code**

`anthropic-skills:<name>` is the prefixed name form for skills synced from claude.ai into Claude Code. Version 2.1.281 (September 23, 2026) stopped showing that form by default in four places: the `/` menu, `/skills`, `/context` and the `/plugin` Installed list. Those views showed the skill's short name instead. One condition applied: the short name was used only when no other command used the same name.